**Customers message at 3 a.m., and launch weeks multiply our tickets. I assumed the only fix was more hiring. True?**

Hiring is not the only option. A support chatbot built on Claude can serve customers at all hours without fatigue, whereas covering every hour with human agents can be costly and challenging to arrange. Spikes work similarly: when query volume jumps suddenly in a peak period, Claude can absorb it without you hiring and training additional staff. Anthropic names both needs, 24/7 availability and rapid scaling during peak periods, among its indicators for using an LLM such as Claude to automate portions of customer support.